A freelance designer takes on work from many different businesses, and she wonders whether a tool that feeds brand details to Claude would know enough companies to be worth adding. Her question is where such a tool gets its information and how wide that pool is.

For the Brandfetch plugin in the Claude marketplace, the listing gives a figure: the plugin is "Backed by Brandfetch's index of 50M+ brands," that is, more than 50 million. The number is the listing's own claim about Brandfetch's index. The plugin brings a brand's logos, colors, fonts, and voice into a Claude conversation, and the listing names that index as what backs it. The listing does not name which brands the index contains, so the figure tells her the stated size of the collection rather than confirming any particular client.